**How much does the model think without a budget?**

After `budget_tokens` is removed, a team running Claude Sonnet 4.6 on the Claude API no longer fixes a thinking allowance and wants to see what adaptive thinking really uses. The way to find out is to replay a sample of actual requests under the new settings while production traffic stays on extended thinking. Answer quality and latency are set beside the previous results. For the amount of thinking, the number to compare is in the response's usage data, at `usage.output_tokens_details.thinking_tokens`.